**Q: Managed Agents on Bedrock: what's the endpoint for making a session, and how do I see the ones I already have?**

In the beta Claude Managed Agents API for Amazon Bedrock, creating and listing sessions share one path, and the HTTP method decides which operation runs:

```
POST /anthropic/v1/sessions    (Create Session)
GET  /anthropic/v1/sessions    (List Sessions)
```

A POST to `/anthropic/v1/sessions` creates a new session. A GET on the same path returns the list of sessions. Entries in that list are reduced versions of each session, so when you need every field of one session, retrieve it individually with GET `/anthropic/v1/sessions/{session_id}`.